**Q: If I add the Sana from Workday plugin to Claude, I assume it can see more Workday data than I can and skips the usual approvals. Is that right?**

No, not according to its Claude marketplace listing. The listing says that Sana uses only the Workday information each person is allowed to see. It also states: "The same permissions, approval chains, and business rules apply to every answer and action." By that description, working through Sana in Claude does not widen your access. The answers draw on information you are already allowed to view, and the actions stay under the same approval chains and business rules.